Which attachments does an organization's AI security server get to allow or deny on claude.ai? Those that a member adds in a chat (the unified Claude experience included) or a project, and those from a connector that are stored as files, images for example, also from the mobile apps or Claude Desktop. The server can't count on seeing text or code files that the app reads itself, uploads in the new version of projects, or any upload type not named as covered. These limits define member attachment coverage for Inference hooks file checks, a Claude Enterprise beta.